**Deciding whether a request suits the Paybooc plugin**

Paybooc, a plugin for Claude that suggests Paybooc Shopping Rewards links to partner online stores, fits some shopping requests and not others. Four questions sort them.

*Is the person shopping for a product and asking about cost or savings?* The plugin's listing names the relevant topics: lowest price, current price, price comparisons, value for money, discounts, sales, hot deals, coupons, cashback, rewards, and how to buy the product cheaper. A request on any of these is the kind that the listing says Paybooc is for.

*Is the item a cash equivalent?* If so, Paybooc is not used. Gift cards and precious metals are the examples given for this excluded category.

*Does the person expect Paybooc itself to find a price, sell the item or take payment?* It does none of the three. Price questions are an occasion for using the plugin, yet looking up prices is outside what it does, along with selling products and processing payments.

*Is there enough information to begin?* The name of the product is sufficient input.

One more point matters to a shopper who already holds a coupon or a card discount. By the listing's account, the rewards stack with store discounts, coupons and card discounts for extra savings. That statement carries a condition: whether a purchase is eligible, and how the reward is paid out, follow the partner's terms.